Should the summary of a skill be narrower or wider? Devin, who coordinates volunteers for a food bank, keeps going back and forth while rewriting the one for his spreadsheet skill.

An Agent Skills `description` can become both at once, along different lines. Take `Process CSV files.` and its improved form: "Analyze CSV and tabular data files — compute summary statistics, add derived columns, generate charts, and clean messy data. Use this skill when the user has a CSV, TSV, or Excel file and wants to explore, transform, or visualize the data, even if they don't explicitly mention "CSV" or "analysis.""

The rewrite is more specific about what the skill does: summary statistics, derived columns, charts and cleaning. It is broader about when the skill applies: CSV, TSV or Excel files, even without explicit keywords. Devin applies both moves to the `description` in his `SKILL.md`.